The individual user, not their organization, owns the link that forms when they enter another app with their Claude account. This is true even though the user is a member of a Claude Team or Enterprise plan, and owners of those plans don't see a list of the linked apps. The link comes from signing in to other apps with Claude, a beta feature.